The Find Your Great connector, which gives Claude read-only access to a user's record of work, has two prerequisites. The user needs a Find Your Great account and at least one connected work integration. The integration matters because the connector's tools read the activity that those integrations capture. Find Your Great connects to Slack, GitHub, Linear and meetings.